`cma-dispatcher` is the Deployment for the dispatcher, which manages sandboxes in self-hosted Claude Managed Agents. A Kubernetes redeploy of an old release stops it first and ends the sandbox pods. Run these for each environment, with its namespace after `-n`:

```bash
kubectl -n cma scale deployment cma-dispatcher --replicas=0
kubectl -n cma wait --for=delete pod -l anthropic.com/role=dispatcher \
  --field-selector=status.phase=Running --timeout=2m
kubectl -n cma delete pod -l anthropic.com/role=sandbox
```

The servers stop next, with `$server` holding the server Deployment's name:

```bash
kubectl -n cma-server scale deployment/$server --replicas=0
kubectl -n cma-server wait --for=delete pod -l anthropic.com/role=server --timeout=90s
```